**From `TypedDict` to union: `MessageParam` in Python**

`anthropic.types.MessageParam` was one `TypedDict` in v1 of the Anthropic Python SDK and is a union of three role types in v2. Calling it now raises a `TypeError`, so write a dict:

```python
# Before
message = MessageParam(role="user", content="Hello")

# After
message: MessageParam = {"role": "user", "content": "Hello"}
```

Subclassing `MessageParam` or `BetaMessageParam` raises a `TypeError` too. Inherit from a role type such as `UserMessageParam`.